**Three Organizations, Three Measures of Automated Review**

Jason Clinton, Anthropic's Deputy CISO, reported results from three companies in his July 21, 2026 article "How Anthropic secures its AI-native software development lifecycle." Each company automated a different part of the work around pull requests (PRs), and each measured a different outcome.

| Organization | What was automated | Reported result |
|---|---|---|
| Anthropic | Agent review of PRs, with a written proof required for each finding | The share of PRs getting substantive review comments grew from 16% to 54% |
| Intercom | Approval of 19% of its PRs | Deployment doubled, and downtime from breaking code changes dropped 35% |
| CircleCI | CI/CD maintenance, through an agent called Chunk | The rate at which agent tasks convert into completed pull requests doubled |

Anthropic's figure concerns how often review produces substantive comments. Clinton ties the growth to confidence in the findings, which the team gained by making agents prove that a finding is valid. He adds a backward-looking measure: Anthropic determined that approximately a third of the bugs behind past claude.ai incidents would have been caught by the automated processes it has since put in place.

Intercom's numbers, which Clinton describes as shared by Intercom, cover both pace and stability. The company auto-approves just under a fifth of its PRs, and its deployment rose while downtime caused by breaking changes fell.

CircleCI's case involves fixing rather than approving. Chunk is an autonomous agent built on Claude. It resolves maintenance issues in continuous integration and delivery pipelines and validates its own fixes before a human ever sees them.

Anthropic's proof requirement and Chunk's self-validation have one feature in common: in both, the agent is made to check or justify its own output.